**Q: What's in `traces/`, and why did it get a `.gitignore` line?**

In an eval made with the claude-api skill's `/claude-api build-eval` command, `traces/` sits under `.claude/hillclimb/<flow>/` (where `<flow>` is the flow being evaluated) and holds the transcripts from the eval runs. The recommended commit leaves it out with this pattern:

```gitignore
**/traces/
```

One exception applies. If the transcripts are themselves evidence that you want in the repo, choose the option "Commit the eval and transcripts", which adds `traces/` to the commit. Without that reason, keep the directory ignored and commit the rest of the eval.